# Code review: summarizing a Managed Agents agent in Python

The function under review takes the parsed JSON body returned by `POST /v1/agents`, the beta Create Agent endpoint of the Claude API, which requires `managed-agents-2026-04-01` in the `anthropic-beta` header.

```python
def summarize(agent):
    return {
        "about": agent["description"].strip(),
        "archived": "archived_at" in agent,
        "role": agent["execution_identity"]["role_arn"],
        "region": agent["model"]["inference_geo"],
    }
```

**`about`.** `description` may be null, as may `system`, so calling `.strip()` on it can fail.

**`archived`.** Testing for the key is the wrong check. `archived_at` is null until the agent is archived and then holds a date-time, so test the value. If the summary later adds `created_at`, parse it as RFC 3339.

**`role`.** Indexing `execution_identity` is safe, since it is always present, but `role_arn` belongs only to the `aws_role` form, where it is the ARN of an AWS IAM role. When runs have no customer-named principal, the value is `{"type": "service_account"}`, meaning the Anthropic-managed service account.

**`region`.** `inference_geo`, the geographic region for model inference, is optional. An agent without it uses the workspace's `default_inference_geo`.

The revised version handles all four cases:

```python
def summarize(agent):
    identity = agent["execution_identity"]
    if identity["type"] == "aws_role":
        principal = identity["role_arn"]
    else:
        principal = "service_account"
    return {
        "about": (agent["description"] or "").strip(),
        "archived": agent["archived_at"] is not None,
        "principal": principal,
        "region": agent["model"].get("inference_geo")
        or "workspace default_inference_geo",
        "labels": agent["metadata"],  # map of strings
    }
```